**When an agent follows instructions meant for a different task**

An agent using a skill sometimes goes down an unproductive path, or has trouble finding the guidance that matters among everything it was given. One cause in Agent Skills is a skill that covers too much. Instructions written for other situations can prompt work that the current task never called for, and relevant material becomes hard to extract. For this reason, the Agent Skills advice is to aim for moderate detail, since overly comprehensive skills can do more harm than good.